The consolidated dataset contract in the claude-for-manufacturing plugin sets a precedence rule for skills that read both the dataset and a raw export. On identity (which part, work order, lot or asset) the dataset wins, because its keys are normalized and its mismatches classified. A raw export's key is unnormalized by definition, so preferring it silently reintroduces the drift `data-consolidate` just resolved. On the measured value, such as a sensor reading or an inspection measurement, the raw export wins, because that is the value as recorded.